A theatre company's lighting-cue assistant gets fresh resources for every production. Once a show closes, the stage manager's tidy-up tool should put those resources away, while outright removal stays with the technical director.

Claude Platform on AWS, which controls access through AWS IAM actions in the `aws-external-anthropic` namespace, supports this split. Environments, vaults and memory stores each have one action for archiving and a different one for hard deletion:

```text
ArchiveEnvironment   POST   /v1/environments/{id}/archive
DeleteEnvironment    DELETE /v1/environments/{id}
ArchiveVault         POST   /v1/vaults/{id}/archive
DeleteVault          DELETE /v1/vaults/{id}
ArchiveMemoryStore   POST   /v1/memory_stores/{id}/archive
DeleteMemoryStore    DELETE /v1/memory_stores/{id}
```

The tidy-up tool's role is allowed the three archive actions. The technical director's role is the one that also receives `DeleteEnvironment`, `DeleteVault` and `DeleteMemoryStore`.